A large partitioned table that needs an efficient query, a multi-CTE query full of joins and aggregations, syntax particular to Snowflake, BigQuery, Postgres or another dialect, and a plain-English data need that has to become SQL are all cases for one skill. A CTE is a named query step defined in a WITH clause. Anthropic's Data Analyst plugin, in the anthropics/knowledge-work-plugins repository, covers these cases with `write-query`. One of its examples targets the large-table case:

```
/write-query We have a 500M row events table partitioned by date. Find the top 100 users by event count in the last 7 days with their most recent event type.
```